**Q: Years of working with LLM APIs taught me that reasoning is scratch work that never touches the context window. True for Claude?**

No. On the Claude API, thinking counts against the context window, and there are documented rules for how it is counted. Token planning that treats thinking as free space leaves out something real.

A second question comes with it in multi-turn work: which thinking blocks from earlier in the conversation are kept. That has no platform-wide answer, because each Claude model has its own behavior for retaining earlier thinking blocks. To plan a long conversation, look up both things in Anthropic's reference on thinking context and caching: the counting rules, and the retention behavior of the specific model you're calling.